Writing a script to schedule a product launch broadcast, a marketing engineer at a bicycle parts maker gets stuck on the very first request. Every other webinar call he has seen has a webinar ID in its path, but his event does not exist yet, so he has no such ID.

The Zoom REST API handles creation differently. According to the webinars reference in the partner-built Zoom plugin in Anthropic's knowledge-work-plugins repository, a new webinar is created with this request:

```bash
POST /users/{userId}/webinars
```

The placeholder in that path is `{userId}`, a user ID, not a webinar ID. He fills in the user ID and sends the webinar's details as a JSON body. Paths built on `/webinars/{webinarId}` are for webinars that already exist, such as when getting, updating or deleting one.